Before Zoom's security review, a Zoom App's responses should all carry the OWASP headers, use HTTPS with no HTTP endpoints, and send a Content Security Policy allowing `frame-ancestors zoom.us *.zoom.us`. OAuth needs PKCE (Proof Key for Code Exchange), state validation on callbacks, server-side token storage and token refresh, since tokens expire in 1 hour. Cookies need `SameSite=None; Secure`. Production code should log no sensitive data to the console, and secrets belong in environment variables, never hardcoded. The partner-built Zoom plugin gathers these ten points as its Marketplace Security Review Checklist.